**I'm tuning a prompt and Claude keeps reaching odd conclusions. Is there a debug view of its reasoning, and does it cost extra?**

Ask for a summary. In the Claude Messages API, the `thinking` field takes a `display` setting, and the value `"summarized"` puts readable text into each thinking block, the part of the response that comes ahead of the answer. In the Python SDK, the argument to `client.messages.create` is:

```python
thinking={"type": "adaptive", "display": "summarized"}
```

Read the summaries to find where your prompt sends Claude off course, or show them to users who want the reasoning. What you get is a summary, never the raw thinking. Turning it on doesn't change the bill: the request costs the same with the summary as without it.